Field technicians use a repair-manual assistant on tablets that often lose signal. When `claude-opus-5-5` refuses a question, the tablet stores the retry and sends it once it reconnects. Retries after short outages get a discount, and those after long ones fail.

The discount is fallback credit, a Claude API beta (`fallback-credit-2026-07-01`). A refusal can carry a token that credits the retry on a fallback model for what the first model read from its cache, and that token lasts 5 minutes. After more than 5 minutes, the API returns:

```text
fallback_credit_token: has expired; retry without it
```

The tablet should then resend the request with no token. Within the window, there is room for a second attempt: if a retry succeeds but `usage.fallback_credit.status` is `not_applied`, a corrected retry can often still redeem the token.